**I passed my environment's `env_` ID to `--environment` in the Claude Code CLI and it got rejected. Isn't that what the flag is for?**

The flag is for self-hosted environments. An ID that starts with `env_` belongs to an Anthropic-hosted environment, and Claude Code rejects those IDs when they're passed to `--environment`. To target an Anthropic-hosted environment from the CLI, use `/remote-env`.

For a self-hosted environment, supply its `ccpool_` ID when you dispatch the session:

```text
--environment <environment-id>
```

With a `ccpool_` ID, the flag overrides your `/remote-env` pick and also the fallback that Claude Code uses when there's no pick. The override lasts for that invocation only. You need Claude Code v2.1.224 or later to use the flag.